An incident commander merged a permission fix an hour ago, the webhook is still failing, and someone suggests waiting a bit longer. The example deploy-rollout triage reference in Anthropic's On-Call Kit, written as fictional content for teams to replace, gives a way to end the waiting. It sets an expected resolution window of about 30 minutes from merge for a grant or config fix, and one apply cycle for a template fix, meaning one run of the automation that applies the config template. If the window is blown, the reference treats the hypothesis as wrong and sends triage back to the first checks "with the receiver's log ruled *in*." By that example, an hour is well past the window, so the commander should drop the current theory, restart the ordered first checks and include the receiver's log.